To change which domains a Claude Tag Bundle allows or blocks, or to manage the bundle's service credentials, a Claude Enterprise organization can use an Enterprise Admin API key it already has, provided the key holds the `write:claude_tag` scope. The calls also need the `experimental-claude-tag-2026-10-21` beta header, since the endpoints are in beta. They are part of the Claude Tag API.